A `PostToolUse` hook in Claude Code fires after a tool call, and the matcher `Write|Edit` narrows it to Write and Edit calls. The configuration below uses that pairing to run `check-style.sh`, a style checker kept in the project's `.claude/hooks/` directory. The command begins with `${CLAUDE_PROJECT_DIR}`, the directory the session started in, so the script is found regardless of the working directory.

```json
{
  "hooks": {
    "PostToolUse": [
      {
        "matcher": "Write|Edit",
        "hooks": [
          {
            "type": "command",
            "command": "${CLAUDE_PROJECT_DIR}/.claude/hooks/check-style.sh",
            "args": []
          }
        ]
      }
    ]
  }
}
```